To see whether Anthropic has an open restriction or ban on an end customer, a platform reads that customer's user profile object from the Claude API (beta). Every open action appears as one entry typed `restriction` or `ban`, and an empty list means none is open. A missing field is a different case: responses under `user-profiles-2026-09-04` and earlier beta headers do not include the list at all. The field in question is `enforcement_actions`.